On WSL2, Windows binaries like `powershell.exe` and `cmd.exe` are launched through an interop socket, and one Claude Code sandbox setting reopens that socket for sandboxed commands. The same setting grants access to VM sockets (address family `AF_VSOCK`) on both Linux and WSL2, along with every Unix socket, including Docker's, which can give control of the host. These effects all follow from `sandbox.network.allowAllUnixSockets` being `true`.